Building Complex Prompts (Industry Use Cases) is Chapter 9 of Anthropic's Prompt Engineering Interactive Tutorial in the anthropics/courses repository on GitHub. It opens with "Complex Prompts from Scratch - Chatbot" and continues with "Complex Prompts for Legal Services." Two exercises follow, one on complex prompts for financial services and one on complex prompts for coding. The chapter's final item is "Congratulations & Next Steps."